A vending-machine restocking tool is being ported from Go to Rust. The Go version searched a failure's text for the reason Anthropic refused a bucket request; the Rust port finds nothing there.

The SDKs differ here. For customer-owned storage requests in Enterprise Frontier Safeguards (EFS, beta), which manage Anthropic's record of your bucket through the Admin API, the Go SDK's error text holds the whole response body, including `error.details.error_code`. The Python, TypeScript, C#, Java, PHP and Ruby SDKs do likewise. In the Rust SDK, the error's text omits the body, so call `error_code()` on the API error to read the code.

Rust also needs its Admin API methods turned on:

```bash
cargo add anthropic --features admin
```

Authenticate with an `org:admin` access token in `ANTHROPIC_AUTH_TOKEN`, and unset `ANTHROPIC_API_KEY`, since the SDK sends the API key when both are set.